**Signing in with Claude and Linked billing, side by side**

Two features built on Claude Platform OAuth answer two different questions: who is this user, and who pays for the Claude usage? Both rest on the same idea, that a person approves a product's request with their Claude account.

| | Signing in with Claude | Linked billing |
|---|---|---|
| What it gives people | Sign-up and login to your product with a Claude account | Payment for the Claude usage in your product through their own Claude organization |
| First step | Set up the OAuth app for sign-in | Set up the OAuth app for Linked billing |
| Next step | Let people sign up from your connector or sign in from your product | Link and bill a test customer |
| Opening it up | Publish the app for review, which is how it reaches any Claude user | Test and publish the app |

The OAuth app in the table is your product's registration with Anthropic.

On the Linked billing side, one detail affects scheduling. An app that is not yet live can be linked only by its test users. The person who will approve for your test customer therefore has to be added as a test user before you try the link.

Both columns share the same status. Claude Platform OAuth is a Beta Service, prerelease software offered under your agreement with Anthropic, such as the Commercial Terms of Service, together with the Service Specific Terms. Its endpoints, parameters, and behavior are subject to change while the beta runs, and it might not suit production use.